**Four mistaken assumptions about Claude API citations**

With citations enabled on its documents, a Messages API request to a model such as `claude-opus-5-6` can return text blocks whose claims carry pointers to supporting passages. These four assumptions lead to errors or missing citations.

**"Anything in the document block can be cited."** Only the text in `source` is citable. The optional `title` and `context` fields reach the model but never serve as cited content, so a fact placed only in `context` can't be quoted as evidence.

**"The conflict with structured outputs affects only `document` blocks."** Structured outputs hold a reply to a strict JSON schema, which can't accommodate citation blocks interleaved with text. The conflict covers `search_result` blocks too. Citations enabled on either block type, combined with `output_config.format` or its deprecated predecessor `output_format`, make the API return a 400 error.

**"A successful request for pure JSON will have its citations."** A user or system prompt such as "Return only a JSON object, no other text." is accepted by the API. The response might nevertheless carry few or no citations, so such prompts should be avoided. Asking for one line per field and parsing the lines in code is the supported route to cited structured data.

**"Prompt caching stores the citations from earlier answers."** Generated citation blocks can't be cached directly. What can be cached is the referenced document. Setting `"cache_control": {"type": "ephemeral"}` on the top-level document content block, next to the setting that enables citations, lets subsequent requests with that document use the cached content. The document has to meet the minimum cacheable length.